**The week-ahead doc Claude Cowork wrote is decent, but it doesn't sound like me, and I can't tell which parts to double-check. Any tricks?**

There is one fix for each problem. For style, drop an example you like into the working folder, the Week-of folder that Claude is pointed at, and Claude matches its structure and voice. For review, add the line "flag anything you're not confident about" to your prompt. Claude's flags then show you where to look first when you go through the draft. You can use both on the same run of the week-ahead prompt: an example in the folder and the extra sentence in the request.